**One private MCP server plus one shared server in a subagent**

Imagine a Claude Code subagent that needs a browser automation server no other part of the session uses, along with the GitHub server your session has already set up. Define the first in full and name the second:

```yaml
mcpServers:
  # Inline definition: scoped to this subagent only
  - playwright:
      type: stdio
      command: npx
      args: ["-y", "@playwright/mcp@latest"]
  # Reference by name: reuses an already-configured server
  - github
```

Both entries live in the `mcpServers` frontmatter field, which allows an inline definition and a string reference side by side.